Teams that would rather review attribution code than write it can hand the job to Claude Code. Nothing in the repository changes until you've approved a plan, test requests to the Claude API wait for your permission, and an engineer should still read the new code afterward. Prepare the organization for end-customer traffic and its credentials, run `claude update`, and start from the repository where requests are built. The tool is the bundled Claude API skill's `/claude-api user-profiles` subcommand.